Two symptoms on Kubernetes have specific explanations when you start the old server in a self-hosted Claude Managed Agents restore. The first is servers that remain stopped after the usual `helm upgrade` of `kubernetes/server/chart`. Autoscaling causes this, and the remedy is the two-step procedure for autoscaled servers. The second is a failed command alongside servers that are ready. A restore removes environment keys created after the backup, and the dispatcher, which manages sandboxes, may hold one of those. The item to inspect is the dispatcher's environment key.